Around lunchtime, a trivia-night question generator lost its access to Claude, although its developer had created the key only three hours earlier and had counted on a full 12. His AWS session had ended in the meantime.

The key was a short-term Amazon Bedrock API key, a bearer token for calling Claude in Amazon Bedrock without signing requests. Twelve hours is its upper limit. The key expires at 12 hours or at the end of the AWS session that generated it, whichever arrives first, so an ended session cuts it short.

Two other limits apply to the replacement. It works only in the AWS region where he generates it, so that region must match the one the app calls. It also carries the permissions of the IAM identity that generates it, and that identity needs `bedrock-mantle:CallWithBearerToken` and `bedrock-mantle:CreateInference`.